At a conference coffee break, a postdoc is asked what he works on and is still explaining background when the session bell rings. His written plan is thorough, but he can't compress it.

The checkpoint for Integration and Synthesis (Skill 8), the last phase of the scientific-problem-selection workflow in Anthropic's Bio-Research plugin, tests this directly. It asks whether the researcher can communicate the project compellingly in 1 minute, 5 minutes and 1 page, and whether all pieces fit together coherently. He would need to manage all three formats, and the parts of his plan would have to agree with one another.

Literature Integration Point 6, attached to this phase, gives him material to work with: final references for the integrated plan, key papers for each section, and communication examples from field leaders.